**AI diligence statements in templates and recognition**

AI diligence statements are written acknowledgments of how AI was used in a piece of work, combined with the author's acceptance of responsibility for it. Organizations building a culture of diligence can take two practical steps with them. The first is to build the statements into templates and workflows so that they are not an afterthought. The second is to celebrate thorough disclosures in the same way that thorough methods sections are celebrated in research.